**Scaling up a Claude financial analysis gradually**

Large data requests can slow a financial analysis in Claude and produce outputs that are hard to interpret. It is more efficient to try your prompt at a modest size, with fewer companies or a shorter date range, and to widen it only after you have seen the result. The tip in short form is to start with smaller test requests before scaling up.